A technology transfer officer at a university is reviewing a professor's sensor invention. He suspects the closest earlier work was never patented at all and appeared in a scientific paper, so a patent-only search would miss it.

Material of that kind is called non-patent literature. The Patlytics connector, a plugin in the Claude marketplace, includes a search for it, and that search runs via OpenAlex. The connector's tool list includes `search_npl`, one of five read-only tools. With it, the officer can search the scientific literature from the same assistant in which he searches patents and looks up their claims. When a colleague asks where the literature results come from, he can name OpenAlex. He signs in with his own Patlytics account, because access is for existing Patlytics users.